**Screen reader mode in Claude Code 2.1.345**

Screen reader mode gained several improvements in Claude Code 2.1.345 (December 10, 2026). MCP questions and forms, tabs and `/diff` began saying what was selected. Ctrl+C cleared the text field in prompts. The Up and Down keys moved through the `/` and `@` suggestions. Enter ran a command only if the user had arrowed to it or typed its full name.